**Listen first, then authorize: ordering in a Zoom App frontend**

Getting the authorization code from Zoom to the backend takes a handler that reads `code` and `state` and sends them in a JSON POST to `/api/auth/token`. In the Zoom plugin's In-Client OAuth example, from Anthropic's `knowledge-work-plugins` repository, that handler is attached first and the authorization request comes afterwards. The handler is the listener for the `onAuthorized` event.

```javascript
zoomSdk.addEventListener('onAuthorized', async (event) => {
  const { code, state } = event;
  const response = await fetch('/api/auth/token', {
    method: 'POST',
    headers: { 'Content-Type': 'application/json' },
    body: JSON.stringify({ code, state })
  });
});

// later, once the challenge has been fetched
await zoomSdk.authorize({ codeChallenge, state });
```